**Sending 250 scanned pages as WebP in one Claude API call**

*Feasible?*

The format is fine: Claude accepts JPEG, PNG, GIF, and WebP. The count depends on the model. A Claude API request can hold up to 600 images, but only 100 on models with a 200k-token context window, so 250 needs splitting there. On claude.ai the cap is 20 per turn.

Check the dimensions too. Once a request has more than 20 images, a stricter per-image dimension limit covers all of them, and images over it are rejected with an `invalid_request_error`. Keeping both sides at or below 3,000 px stays within it on all platforms. Request size can also run out before the image count does; it's 128 MB on the first-party Claude API.